An endpoint administrator already pushes MCP servers to the company's Claude Desktop users. When developers ask for the same servers in Claude Code, she notices that the setting has an identical name in both products and copies the value across. No servers appear.

The shared name is misleading. Claude Desktop's `managedMcpServers` holds an array whose entries have a different shape. Claude Code's `managedMcpServers` (v2.1.259 or later) holds an object keyed by server name, with entries shaped like HTTP or SSE servers in a project `.mcp.json` file. Claude Code doesn't accept the array form; it records a notice instead of loading it. Copying in the other direction is also a mistake.

She writes the Claude Code version from scratch:

```json
{
  "managedMcpServers": {
    "records": {
      "type": "http",
      "url": "https://records.example.com/mcp"
    }
  }
}
```